**Q: Long agent session, tons of events. Max page size, and how do I get page two?**

On the Claude API's List Events endpoint for Managed Agents sessions (beta), the optional `limit` query parameter is an int32 with a maximum of 1000. To fetch more, take the `next_page` value from the previous response and pass it as the optional `page` query parameter:

```
GET /v1/sessions/{session_id}/events?limit=1000
GET /v1/sessions/{session_id}/events?limit=1000&page={next_page}
```

The `page` value is a string and an opaque cursor. It isn't a page number, so sending `page=2` is the wrong approach. Copy the cursor from `next_page` as you received it, without building or parsing it yourself.